**Step zero for a platform debugging its EFS offering**

Refused workspace changes, missing Claude Console controls and empty customer statuses each have their own fix, but one check comes before all of them. If your platform offers Enterprise Frontier Safeguards (EFS) to its customers on Claude Platform, start by ruling out outdated tooling. Samples that work with the eligibility list, or that mark a customer, require the newest release of the client SDK or of the `ant` CLI.